**`textconv` filters and diff drivers in cloud session diffs**

`textconv` filters and diff drivers configured in a repository have no effect on the diff view of a Claude Code cloud session. Claude Code computes those diffs from raw git blob content, so that configuration doesn't apply. The diff view is the one you open by clicking the line counts on the **Changes** card after Claude pushes its changes to a branch.